**Moving from Claude Fable 5 to Claude Fable 5.1 and I want to understand the thinking check before changing code. Where's it explained?**

Use the `migrate` subcommand of `/claude-api`. It explains the preserved-thinking check, under which a `thinking` block must match the conversation that produced it, and it lists the append-only form of each edit: the way to get the same effect without altering what was already sent.

In the migration from Claude Fable 5 to Claude Fable 5.1, look for Breaking change 3, which describes it as a three-step check. Read that first if the check is new to you. The `preserved-thinking-migration` subcommand is the executable form for an existing harness.